The support inbox of a moving-company software vendor holds two reports about its Claude setup tool for Slack. One customer sees `503` each time it adds a plugin. Another sees a `403` that mentions remote sessions.

Both symptoms can come from the customer's organization rather than from the tool. The tool calls the Claude Tag API (beta, Claude Enterprise organizations only) to add to a Claude Tag Bundle, the set of instructions, repositories, plugins, credentials, and domain entries attached in Slack. An organization that stores its data outside the US gets `503` on every try to add, so retrying never succeeds. An organization that is not enabled to run Claude's sessions in the cloud can get `403` `remote_sessions_not_enabled`. The vendor's reply should send each customer to its own Anthropic account team, which can confirm what that organization can change.